**curl example for denying a spend limit increase request**

*"Just need a working curl for the deny call. Headers?"*

Here is a call to Deny Spend Limit Increase Request, from the Claude API's beta organization API:

```bash
curl https://api.anthropic.com/v1/organizations/spend_limit_increase_requests/$SPEND_LIMIT_INCREASE_REQUEST_ID/deny \
    -H 'Content-Type: application/json' \
    -H 'anthropic-version: 2026-10-21' \
    -H "Authorization: Bearer $ANTHROPIC_API_KEY" \
    -d '{}'
```

Put the request's ID in `SPEND_LIMIT_INCREASE_REQUEST_ID` and your key in `ANTHROPIC_API_KEY`, which travels as a bearer token in the `Authorization` header. The `anthropic-version` header is optional for this endpoint; this example sets it to `2026-10-21`. The body is the empty JSON object `{}`, so Anthropic will email the requester, since `suppress_notification` isn't set.